**`mcpdo`**

`mcpdo` is the experimental connection client that comes with the Model Context Protocol (MCP) Inspector package. It is installed as a second bin, separate from `mcp-inspector`. The `mcp-inspector` launcher, which selects among the web, CLI, and TUI clients, does not lead to it. `mcpdo` also takes no mode flag, so `--web`, `--cli`, and `--tui` do not apply to it.